**Is server-added text only a Claude Tag thing? We just use Cowork in the cloud.**

It applies to you too. In any remote session, Cowork in the cloud included, Anthropic's servers can add text meant for Claude to a `user` message. The Compliance API transcript handles that text in two ways that matter for Claude Enterprise reviewers: some of it is left out, and the part that stays isn't always marked as added.

A `user` message can therefore hold less than Claude received and more than the person wrote. In Claude Tag and the new projects experience, some added text sits between the XML-style tags `<system-note>` and `<session-context nonce="...">`, but those tags don't cover all added text.